**Memory tool: the initializer session**

The initializer session is the first step of the multisession software development pattern for the Claude API's memory tool, the client-side tool that keeps Claude's files across sessions. It runs first and sets up the memory files before any substantive work starts. Three items belong in the setup. A progress log tracks what has been done and what comes next. A feature checklist defines the scope of work. A reference points to any startup or initialization script that the project needs.